Whether compliance logging is switched on for a particular Claude organization can be read from that organization's effective settings, which the Compliance API returns at `GET /v1/compliance/organizations/{organization_id}/settings`. The entry to look for is called `compliance_api_logging_enabled`. On a plan without the Compliance API the response leaves this entry out altogether instead of reporting a value for it.